**Drafting a runbook for our MCP tunnel on Claude Platform. Which credentials does the running stack depend on, and which container uses each?**

List two. The tunnel stack (the proxy and cloudflared containers) in MCP tunnels, a research preview, needs these at runtime:

- **Tunnel token:** authenticates cloudflared's outbound connection.
- **Server certificate:** signed by a CA registered on the tunnel. The proxy presents it during the inner TLS handshake with Anthropic's back end.

Record how they are supplied as well. With programmatic access, the setup component fetches the token, generates the CA and certificate, and registers the CA. In manual mode, you copy the token from the Claude Console, create the CA and certificate yourself, register the CA in the Console, and supply the token and certificate as secrets.